**Where PowerPoint file creation guidance comes from for strip profiles**

For creating the PowerPoint file behind a strip profile, a short company profile deck used in pitch books and client presentations, Claude is pointed to the PPTX skill. The pointer reads "Reference the PPTX skill for PowerPoint file creation", and it follows the quality checklist in fsi-strip-profile, one of the skills in Anthropic's investment-banking plugin in the anthropics/financial-services repository.